**Q: I'm fairly new to this and keep seeing "MCP server" on the Close page in the Claude marketplace. What does that piece actually do between Claude and my CRM?**

It is the link between the two. Its Claude marketplace listing describes the Close MCP server as a secure, standardized interface that lets Claude directly access and interact with your Close data. MCP is short for Model Context Protocol, the protocol the server uses to connect Close to Claude. According to the listing, the purpose of that connection is that Claude can use Close as a trusted system of record. The data it can read includes leads, contacts, opportunities and activities.